# Misconceptions about bringing your own CA to an MCP tunnel

A Claude Enterprise MCP tunnel can run with a certificate authority (CA) and key that you supply: `caSecret` on Helm, or `--ca-dir` in the Docker Compose `setup` service. Four beliefs about replacing that CA are wrong.

**"The company CA is the safest choice."** Supplying a CA with its key puts the key in the deployment, where anyone who can read the namespace's Secrets (Kubernetes) or `data/` (Docker Compose) can read it. Use a CA made for this tunnel only. The procedure for replacing your own CA is meant solely for installs that supplied a CA and its key.

**"The CA is usable until its expiry date."** The setup component issues 90-day server certificates and turns down a CA that expires in less time. Finish the replacement while more than 90 days remain.

**"Any leftover working directory will do."** The replacement CA is generated with `openssl req -x509` in a new, empty directory under `umask 077`, producing `ca.key` and `ca.crt`. It uses an EC key on `secp384r1` with named-curve encoding, `-sha384`, `-days 1825` and `CN=MCP Tunnel CA`. Its extensions are `basicConstraints=critical,CA:TRUE,pathlen:0`, `keyUsage=critical,keyCertSign,cRLSign` and `subjectKeyIdentifier=hash`.

**"Docker Compose keeps the old CA files."** The deployment command writes over them in `data/own-ca/` before setup runs:

```bash
sudo install -m 0400 -o 65532 -g 65532 /path/to/ca.crt /path/to/ca.key data/own-ca/ &&
  docker compose run --rm -T setup
```

Run it from the deployment directory, on the first host if you added hosts, with `/path/to` replaced by the new CA's directory. Ahead of the first run only, read the old certificate with `sudo cat data/own-ca/ca.crt` and put it in your secrets manager with the old `ca.key`. Going back needs both, so keep them until the old CA is revoked.